A plain string becomes a Claude API request in Go through a few layers of wrapping. `anthropic.NewTextBlock` makes the string a text block, `anthropic.NewUserMessage` makes that block a user turn, and the turn goes into a `[]anthropic.MessageParam` slice. Together with a model constant such as `anthropic.ModelClaudeOpus5_6` and a `MaxTokens` value of 1024, it is sent by the Anthropic Go SDK's `client.Messages.New`, whose `err` result needs testing.

```go
question := anthropic.NewUserMessage(anthropic.NewTextBlock("How do tides form?"))

message, err := client.Messages.New(context.TODO(), anthropic.MessageNewParams{
	Model:     anthropic.ModelClaudeOpus5_6,
	MaxTokens: 1024,
	Messages:  []anthropic.MessageParam{question},
})
if err != nil {
	panic(err)
}
```